Well-scoped work that has to be done both quickly and capably has its own suggested starting model on Claude Platform. A coding task of this kind might be a bug fix or targeted code generation. An agent task might be agentic tool use. Data analysis, content creation, and visual understanding belong to the same group of coding, agent, and enterprise workloads. The model to consider first for all of them is Claude Sonnet 5.6.